# Recipe: Attach a Claude Tag Bundle by Display Name in Python

Operators often know a Bundle (a named set of access for Claude in Slack) by its name and not by its `capp_` ID. This recipe finds the ID and attaches the Bundle to a channel, using the beta Claude Tag API for Claude Enterprise organizations.

```python
import anthropic

client = anthropic.Anthropic()

bundles = client.beta.organization.claude_tag.bundles.list()

bundle_id = None
for bundle in bundles:
    if bundle.display_name == "Support tools":
        bundle_id = bundle.id
        break

if bundle_id is None:
    raise SystemExit("No Bundle with that name")

target = client.beta.organization.claude_tag.bundles.targets.create(
    bundle_id,
    target={
        "type": "slack_channel",
        "slack_channel_id": "slch_011CZkZmRt4vNq8sHbYw2KdX",
    },
)
print(target.id)
```

**The lookup.** The list response is paginated, with a `data` array and a `next_page` field, yet the code never touches either one, because the `for` loop requests more pages as needed. Results arrive newest first. Besides `id` and `display_name`, each Bundle has `type`, `description`, `instructions`, `created_at`, and `updated_at`.

**The channel.** `slack_channel_id` takes the Claude Tag `slch_` ID, not the ID that Slack itself assigns. Consider who is in the channel before you run this, since members can use the Bundle through Claude. Keep sensitive Bundles to private channels.

**The effect.** The call returns a Bundle target, meaning one attachment. Claude Tag then tells sessions already running in the channel that their access changed.

**A second run.** Repeating the script with the same Bundle and channel hands back the existing Bundle target.